**Q: I saw Roboflow mentioned as something you can add to Claude. What is it, and where do I find it?**

Roboflow is listed as a plugin in the Claude marketplace, at claude.com/marketplace/plugins/roboflow. Its tagline there reads "Build, search, and run computer vision with Roboflow," and the page carries an "Add to Claude" link. The plugin connects an AI agent such as Claude to Roboflow. According to the listing, the connected agent gains Roboflow tools and skills for computer vision work, such as managing datasets and training models. The page also names individual tools that the plugin provides, among them `agent_chat`, `autolabel_start`, `devices_list` and `image_upload`.